`interrupt.ts` is the TypeScript reference example for interrupting a Claude Managed Agents session. It works in three steps. First, it watches the event stream and sends `user.interrupt` the moment a `span.model_request_start` event appears. Second, it drains the stream until the session reaches idle, since an interrupt takes effect at a safe boundary rather than instantly. Third, it calls `sessions.retrieve()` to verify the result.